# Worked example: a 450-page manual on Claude Sonnet 4.6

A team has a 450-page equipment manual in PDF form, about 320k tokens of input. It wants a chat assistant over the manual and a one-time rewrite as a long training guide, both on the Claude API with Claude Sonnet 4.6.

**Fitting the input.** The manual exceeds 200k tokens. Since March 13, 2026, the 1M token context window has been out of beta for Claude Sonnet 4.6 and Claude Opus 4.6, at standard pricing, so the request works with no beta header. Page count is a separate limit: with the 1M window, a request may hold 600 images or PDF pages, up from 100. All 450 pages fit in one request.

**Caching the chat.** The team turns on automatic caching, a Messages API feature launched on February 19, 2026 on the Claude API and Microsoft Foundry. One `cache_control` field in the request body is enough. The system caches the last cacheable block and advances the cache point as the conversation lengthens, so nobody manages breakpoints by hand.

**Streaming faster.** The chat interface uses extended thinking but never shows it, so the team adds this setting to its thinking configuration (only the relevant field is shown):

```json
{"thinking": {"display": "omitted"}}
```

Thinking blocks then arrive with an empty `thinking` field. The `signature` is kept for multi-turn continuity, and billing does not change.

**Writing the guide.** The rewrite goes through the Message Batches API with the beta header `output-300k-2026-03-24`. For Claude Sonnet 4.6 and Claude Opus 4.6, that header has allowed `max_tokens` up to 300k on batches since March 30, 2026, which permits a much longer output in a single turn.